Information exchange and handoffs between teams go more smoothly when everyone uses one AI meeting note taker, whatever virtual meeting platform they happen to be on. That is the view of Richard Tasker, Director of Product Management at Otter. Cost often confines specialized tools to particular teams, and Anthropic's case study says competitive pricing is what allows a whole company to deploy Otter instead, which breaks down traditional information silos.